**Got a `create` command from Claude's memory tool. What should my handler do with it, and in what order?**

**Answer:** A `create` command from the Claude API memory tool asks your code to save a note, and handling it takes three steps.

1. Check the path. Confirm that it points inside the memory folder before you touch any file.
2. Write the file. Save the `file_text` value from the command in the real file that the path matches.
3. Send the result. Reply to Claude with a `tool_result` block containing a short message, such as "File created successfully at: /memories/rules.md".

The check comes first because a path can lead out of the memory folder. If it fails, refuse the command and return a `tool_result` with `is_error` set to true.